Sorted by reliable knowledge cutoff (how far a model's knowledge is most extensive and dependable), the order starts with Claude Opus 5.6 and Claude Sonnet 5.6 at Oct 2026. Claude Fable 5.2 and Claude Haiku 5.5 follow at Jun 2026. Last, at May 2026, comes a legacy model that reads text and images, answers in text, and has a training data cutoff in that same month: Claude Opus 5.